# Code Review: Field Names in a Service Built on the Anthropic Java SDK

The service under review moves from an Anthropic Java SDK version before 3.22.0 to 3.26.0. Its notes list the API fields that it reads, and it contains one string comparison.

```text
webhook event:             data.id
skill delete response:     id
telemetry destination:     delivery_health.last_error
telemetry delete response: id
```

```java
boolean exposed = "credential-exposure".equals(reason); // reason holds a plugin's content_scan.reason
```

**Comment 1, blocking.** The comparison fails silently. In 3.22.0 (2026-12-14), `content_scan.reason` became an enum and its values changed from kebab-case to snake_case, so the value is `credential_exposure`. Code that compares the old strings stops matching and raises no error.

**Comment 2, blocking.** Both telemetry paths are out of date. Version 3.23.0 (2026-12-16) added telemetry destinations outside beta and removed deprecated fields from the beta resource. Read `last_error`, `last_error_at` and `last_success_at` under `delivery_health.traces`. The response to a delete carries `telemetry_destination_id` instead of `id`. That release also made the beta resource stop sending a beta value by default and gave it the same fields as the generally available API.

**Comment 3.** Version 3.22.0 deprecated `data.id` in webhook event data and added named resource IDs such as `session_id`. Switch to the named field.

**Comment 4.** The generic `id` in delete responses was deprecated in stages. Version 3.22.0 added `skill_id`, `message_batch_id`, `telemetry_destination_id` and similar fields, 3.25.0 (2026-12-18) covered Claude Tag delete responses, and 3.26.0 (2026-12-21) covered more delete responses. For the skill delete response, read `skill_id`.